The cost limit per task determines whether a measured latency search on a Claude API workload ends with two distinct winners. The search normally reports the fastest eligible configuration at no more than today's cost and the fastest within the cost limit. Whenever the limit is no higher than today's cost, one configuration is both results, and the report says so. This limit is separate from the budget spent on measuring.